A company may patent in order to assert, to protect its freedom to operate (FTO), or to earn licensing revenue, and each aim raises a different question. Asserting calls for an assert-worthy asset and a landscape where suing makes sense, with broad mechanism claims carrying more offensive value than narrow patents that are easily designed around. Defending FTO calls for an area where competitors are filing, because a defensive filing anywhere nobody files wastes money. Licensing calls for knowing who would pay and in what circumstances. These three checks belong to the strategic-value screen of the invention-intake skill, in the ip-legal plugin of Anthropic's claude-for-legal repository.